**I'm measuring how long each phase of a workflow run takes. `workflow_run.phase_ended` has three ids, so which one pairs it with the start?**

Pair them by `phase_started_id`. In Claude Managed Agents (beta), the `workflow_run.phase_ended` event of a dynamic workflow run carries `workflow_run_id`, `workflow_run_phase_id` and `phase_started_id`, and the last of these is the one that matches a phase's end to its start.

Avoid pairing by position. Today phases run one at a time, in the order of the `phases` list from `workflow_run.created`, each at most once, but the API doesn't promise that behavior. Timing code should therefore accept more than one open phase at once, a started phase that isn't in the list, and listed phases that never start.